# Worked example: confirming the variable in a `-p` run and an Agent SDK app

A developer works in an isolated container whose contents can be lost, on Claude Code v2.1.311 or later. She sets `CLAUDE_CODE_EVEN_MORE_DANGEROUSLY_SKIP_PERMISSIONS`, which lets `rm` and `rmdir` on critical paths (such as the working directory itself) run unprompted in `bypassPermissions` mode, knowing that `rm -rf ~` could run unasked.

**The `-p` run.** Claude Code reports the variable's status in a startup line, which a `-p` run sends to stderr, so she captures that stream:

```bash
export CLAUDE_CODE_EVEN_MORE_DANGEROUSLY_SKIP_PERMISSIONS=1
claude -p "clean the build output" --permission-mode bypassPermissions 2> startup.log
```

The log contains `is set, so dangerous rm commands can run without a prompt`. Removals can therefore skip the prompt once managed settings and plugin hooks have loaded.

**The Agent SDK app.** Her app shows no line at all. Silence here doesn't prove the prompt is on: an app that passes no `stderr` option never sees the notice, while removals can still run unprompted. She adds the `stderr` option to read it. Had the line been missing for another reason, she would check that the variable is in the launch environment, that the session can enter `bypassPermissions` mode, and that `claude` isn't running inside another session.

**A later change.** She adds a `canUseTool` callback, and the variable stops having an effect. Anything else that handles permission prompts does this: a `canUseTool` callback or a `--permission-prompt-tool` without `--permission-prompts none`, a `PermissionRequest` hook with any matcher, or a mod handling that event. Removing whichever applies and restarting `claude` clears that cause.